Sending the next turn soon after the previous one can make a Claude Managed Agents (beta) session cheaper per token. Prompt cache entries live for 5 minutes unless a different lifetime applies, and a turn that lands inside that window is served in part by cache reads. To see how many tokens went into creating cache entries, and under which lifetime, look at the session's `usage.cache_creation` object, which reports them as `ephemeral_5m_input_tokens` and `ephemeral_1h_input_tokens`.